Create Invite is a Claude API endpoint in the beta organization group, called with `POST /v1/organizations/invites`. It invites a user to join the organization, and it identifies that person by email address. The request carries the address and the role the person should receive, and a successful call returns a `BetaOrganizationInvite` object that describes the invite.

```
POST https://api.anthropic.com/v1/organizations/invites
```